A power failure took down every server at a small auction house from 1:30 to 4:20 a.m. Its self-hosted Claude Managed Agents setup has an hourly bid summary and a catalog check at 2 a.m. After recovery, the developer saw one bid summary start and no catalog check.

Both jobs are scheduled deployments, which run an agent at set times. After an outage in which every server is down, only the latest missed run starts, and only if it is less than an hour late. The 4 a.m. bid summary was 20 minutes late, so it started, while the 2 and 3 a.m. summaries were skipped. The catalog check was more than two hours late and did not start.

Skipped runs can be found by searching the server's log for `skipped a deployment's scheduled runs`. The creator of a scheduled deployment can also run it manually.